**Q: Our repo has a project MCP server configured, and my coworkers can use its tools in Claude Code. I pulled the same code and I don't get those tools. What am I missing?**

Possibly the approval. When a project MCP server has been added in Claude Code but its tools don't appear, the cause can be that you haven't approved the server, or that you rejected it when Claude Code asked.

Approving the server fixes this. The `/mcp` command shows connected MCP servers and their status, and `/context` lists MCP tools among the things loaded into the current session, so you can use both to check where things stand.